A paralegal at a small logistics firm wants help reviewing the company's AI use, but IT has not approved any link to the firm's file storage or chat. She wonders whether setup is worth starting.

It is. The ai-governance-legal plugin, in Anthropic's claude-for-legal GitHub repository, opens with a cold-start-interview skill that checks three kinds of connectors, meaning links to outside services: document storage (Google Drive, SharePoint, Box), scheduled-tasks and Slack. None of them is required, because the core features work with file access alone. A feature whose connector is missing falls back to a manual step instead of failing silently. She can begin now:

```
/ai-governance-legal:cold-start-interview
```

The interview reports which connectors it found and which features will run manually.